**I thought everything Claude Code remembers had to be typed into CLAUDE.md by hand. A colleague says it also keeps its own notes. Who's right?**

Your colleague is right. Claude Code has a second memory system called auto memory, which holds learnings and patterns that Claude writes itself. Examples include build commands, debugging insights and preferences discovered from corrections.

Auto memory complements CLAUDE.md files and does not replace them. CLAUDE.md holds the instructions and rules that you write and check into source control, such as coding standards, project architecture and workflows. Auto memory is the model-written counterpart. Both serve cross-session persistence in Claude Code, and they work alongside compaction, which summarizes long conversations.